A value such as `env_011CZkZ9X2dpNyB7HsEFoRfW` is an environment identifier in the Claude API. When deleting an environment, that string is placed in the URL itself, in the last segment of `/v1/environments/{environment_id}`. The segment is the path parameter called `environment_id`, and the beta Delete Environment endpoint has no other path parameter.